# Why Statefulness Shapes Data Retention in Claude Managed Agents

An agent that works for minutes or hours has to keep its progress somewhere. Claude Managed Agents, Anthropic's beta agent harness, keeps it on the server. A session, meaning a running agent instance performing a task, is long-running and can resume cleanly after a pause. Three things are stored server-side: the conversation history, the state of the sandbox, and the outputs.

This statefulness is deliberate, and it has two consequences for eligibility. Managed Agents is not currently eligible for Zero Data Retention (ZDR), and it is not currently eligible for coverage under a HIPAA Business Associate Agreement (BAA).

The two rules differ in their exceptions. ZDR has one: self-hosted Claude Managed Agents under Legacy ZDR. In that arrangement the whole Managed Agents service runs on the customer's infrastructure, and the customer stores the session data. The HIPAA status is stated across the product: ineligibility applies to all Managed Agents sub-features.

Stored data stays under the developer's control. A transcript persists until someone deletes it, and sessions can be deleted through the API at any time. Uploaded files are handled on their own, with a separate deletion that is likewise available through the API whenever it is wanted. A full cleanup after a task that used uploads therefore has two parts: removing the session and removing the files.